The Claude API Go SDK covers two things for Go developers: calls to the Claude API, and tool use through `BetaToolRunner`, which is a beta feature. The Agent SDK is outside that scope, as it is not yet available for Go. A Go codebase can therefore send messages with `client.Messages.New` and work with tools in beta, but it has no Go version of the Agent SDK to import.